**Q: Any Claude sample for chatting with financial data and seeing it visualized?**

The Financial Data Analyst quickstart covers this. It is part of Claude Quickstarts, the collection of starter projects for the Claude API in the GitHub repository anthropics/claude-quickstarts. The project is a financial data analyst powered by Claude, and it shows how to combine Claude's capabilities with interactive data visualization so that financial data can be analyzed via chat. As with every project in the collection, it needs a Claude API key and is intended as a base to build upon and customize.